**I want to compare memory versions on Amazon Bedrock by hash and size. Are those always filled in, and does `path` show where the memory lives today?**

They are not always filled in, and `path` is historical. On a memory version in a Managed Agents memory store (beta), `content_sha256` is the SHA-256 digest of the content as of that version, written as 64 lowercase hex characters. `content_size_bytes` is the size of that content in bytes. Both are `null` when `operation` is `deleted` or when the version is redacted. The `path` field gives the memory's path at the time of that write, and it is `null` when the version is redacted. These fields come from one version:

```json
{
  "content_sha256": "ba7936d94c84d948a2232088f78228f175df6a8353b2d5bc9228eee5794a0024",
  "content_size_bytes": 28,
  "path": "/preferences/formatting.md"
}
```